A sales ops agent is one of the ideas offered to participants who are stuck in the Freeform breakout, the build-your-own exercise in Anthropic's agent-sdk-workshop. It combines two tool categories from the workshop's component library, `knowledge` and `support`, and its job covers customer research and CRM context. Since Freeform pre-selects nothing, the participant enables those categories in `config.py` and writes the system prompt.